# Worked example: reading a complete iMessage access.json

This file configures the iMessage channel plugin for Claude Code, which is published in `anthropics/claude-plugins-official`. It lives at `~/.claude/channels/imessage/access.json`.

```json
{
  "dmPolicy": "allowlist",
  "allowFrom": ["+15551234567", "friend@icloud.com"],
  "groups": {
    "iMessage;+;chat123456789012345678": {
      "requireMention": true,
      "allowFrom": []
    }
  },
  "mentionPatterns": ["^claude\\b", "@assistant"],
  "textChunkLimit": 10000,
  "chunkMode": "newline"
}
```

All six top-level keys appear: `dmPolicy`, `allowFrom`, `groups`, `mentionPatterns`, `textChunkLimit` and `chunkMode`.

Follow a message through the one enabled group. Its entry sets `requireMention` to `true`, which makes `mentionPatterns` a required key, because iMessage offers no structured mentions to detect. The two patterns are regexes matched without regard to case. A member writes "Claude, what time is the train?" and the text matches `^claude\\b`, since it starts with the word and the capital letter makes no difference. "Can @assistant check the time?" matches the second pattern. "I asked claude yesterday" matches neither one, as the first pattern is anchored to the start of the message, and the assistant stays silent.

Now consider the reply. `textChunkLimit` gives the threshold at which outgoing text is split, and 10000 is its default value. The purpose is readability alone, since iMessage has no length cap. `chunkMode` decides where a split falls. Here it is `newline`, which prefers paragraph boundaries; the alternative, `length`, cuts exactly at the limit. A lower threshold can be set from a Claude Code session:

```
/imessage:access set textChunkLimit 5000
```